A solo founder on the Max plan relied on the very large context version of one Sonnet model to work across his sprawling codebase. He read that it was going away and wanted to know what replaced it and what he had to do.

The Claude Code 2.1.49 changelog announced that Sonnet 4.5 with 1M context was being removed from the Max plan. It was giving way to Sonnet 4.6, which Anthropic described there as "our frontier Sonnet 4.6 model" and which by then had 1M context too. The announcement asked users to make the switch themselves with this command:

```
/model
```

He opened `/model` in Claude Code and chose Sonnet 4.6. Because Sonnet 4.6 had 1M context, the move kept the context size he depended on.